Newcomers who don't know where to start with Claude Code are pointed to the CLI: install it, then run it inside a project directory. People who prefer to avoid terminals have another route that puts a graphical interface on the identical engine, and that route is Claude Code Desktop. It fits anyone who wants to review changes visually, run sessions in parallel, or use a managed setup. Its features include a diff viewer and app preview, and computer use (Claude controlling your screen) is included when the plan supports it.